**Does web fetch still work once async tools are on?**

*I run Claude Managed Agents sessions (beta) with async tools. My custom tool returns links to product pages. Since the link shows up in a tool result, it counts as having appeared in the session for web fetch, right?*

That isn't guaranteed. Web fetch is supported in a Managed Agents session with async tools, but there is one caveat: a URL inside a custom tool's result might not count as a URL that appeared in the session. Don't build your flow on the assumption that returning a link from your tool is enough for a fetch. When the agent has to fetch one of those product pages, confirm that the link is one you expect and then send it in a `user.message`.